A Claude Tag channel rule's environment, the self-hosted environment chosen for Slack channels by name pattern, is skipped in three kinds of conversation:

* Slack Connect channels, which are shared with another company
* Direct messages and group DMs
* Channels where a guest's presence makes Claude run with channel-only access

Claude gives no notice in the conversation when it passes over the rule, so a matching name alone doesn't establish that sessions run on your runners.